The domain settings `allowed_domains` and `blocked_domains` apply from three places at once to a roster agent's `web_search` and `web_fetch` calls in Claude Managed Agents multiagent sessions (beta). A roster agent is one that a coordinator agent can delegate to. Its calls are bound by its own lists, by the lists of every agent that called it, and by the coordinator's current lists. Allow-lists combine by intersection and block-lists by union, which means delegating a task never opens more of the web.